A pull request description can carry a section that reports on testing. If tests were run in the current session and the user requests that section, or simply asks what was tested, the Kane CLI Agent Tests plugin has a skill that produces a brief "Tested" write-up with the acceptance criteria in it. Outside those conditions the skill, `kane-pr-evidence`, is not meant to be used.